**`Work.Poll` and `Work.Ack` in the Anthropic Go SDK**

`client.Beta.Environments.Work.Poll` polls an environment for self-hosted work with GET /v1/environments/{environment_id}/work/poll, and its string argument is the environment ID. `client.Beta.Environments.Work.Ack` sends POST /v1/environments/{environment_id}/work/{work_id}/ack, and its string argument is the work ID. The two are beta methods of the Anthropic Go SDK and share a return type, `*anthropic.BetaSelfHostedWork`, paired with an `error`.

```go
client.Beta.Environments.Work.Poll(ctx context.Context, environmentID string, params anthropic.BetaEnvironmentWorkPollParams) (*anthropic.BetaSelfHostedWork, error)
client.Beta.Environments.Work.Ack(ctx context.Context, workID string, params anthropic.BetaEnvironmentWorkAckParams) (*anthropic.BetaSelfHostedWork, error)
```